Members of a comic-collectors' community post cover pictures in whatever format they have, and the site wants alt text for each one. The developer plans to convert every file to JPEG before sending it to Claude Opus 5.6 (`claude-opus-5-6`).

For four formats, that conversion can be skipped. Claude reads images as well as text in Messages API requests, and these media types are supported:

| Format | Media type |
| --- | --- |
| JPEG | `image/jpeg` |
| PNG | `image/png` |
| GIF | `image/gif` |
| WebP | `image/webp` |

There are also two ways to deliver a picture. An `image` block's `source` can have the type `base64`, which carries the encoded file in the request, or the type `url`, which references the image by its web address. Files that members upload can go as `base64` with the matching `media_type`, and covers that already have an address can go as `url`.